**Code review flagged `error=str(exc)` in our download failure handling. More detail seems more helpful to me. What's wrong with it?**

The reviewer is right. When a driver for the browser toolset (Anthropic Python and TypeScript SDKs, beta) reports a `download_failed` state change, the entry that tells the SDK a download didn't complete, its `error` value should be a fixed phrase that you wrote in advance. An exception's text can contain the file's path or the download URL, and copying it into `error` passes those details along. Pick a constant string, for example `"The download did not complete"`, and use it whatever the exception says. The advice holds in TypeScript too, where an error's message shouldn't become the `error` value.